Claude Opus 4.1 and Claude Opus 4 are listed at $15 / MTok for base input and $75 / MTok for output, where MTok is one million tokens. Their prompt caching rates are $18.75 / MTok for 5-minute cache writes, $30 / MTok for 1-hour cache writes and $1.50 / MTok for cache hits. Both are retired, with exceptions: Opus 4.1 remains on Claude Models on Google Cloud (Google managed) and Bedrock, and Opus 4 on Claude Models on Google Cloud (Google managed).